**Downloading a Claude Code plugin archive with an expiring credential**

Some plugin archives are protected by a credential that expires. For that case, a plugin entry in a Claude Code `marketplace.json` can name a command whose output is a single JSON object containing the headers for the archive download. The command goes in `headersHelper`, which needs Claude Code v2.1.238 or later. Because `strict` defaults to `true`, the same entry has to set `"strict": false` explicitly. The command name below is a placeholder:

```json
"name": "my-plugin",
"headersHelper": "get-download-headers",
"strict": false
```